**`kubernetes: { role: cma-server }` in a Vault secret store**

`kubernetes: { role: cma-server }`, placed under a `secret_store` of type `hashicorp_vault`, makes a self-hosted Claude Managed Agents server log in to Vault with its pod's service account token. Use it only on a Kubernetes install of your own in which the server pod has such a token. Pods from the server Helm chart have none, so the method doesn't work with the chart. On the Vault side, bind the Kubernetes role to the namespace and service account of the server, not to `cma`, which is the sandboxes' namespace.